# Troubleshooting: No Output from the Claude Agent SDK Workshop Demo

**Symptom.** You cloned anthropics/agent-sdk-workshop, the workshop for the Python Claude Agent SDK (claude-agent-sdk-python), and the demo is not producing output, although setup should take less than 2 minutes.

**First step.** Run the workshop's setup checker:

```bash
./workshop check
```

The script exists to find setup problems before the timed exercises begin. The problems it catches include these:

- The Python version is wrong.
- The API key is missing.
- You edited `.env.example` when you should have edited `.env`.

**Retrace the sequence.** The intended order is to clone the repository, run `pip install`, create the environment file, paste the key into `.env` and launch the demo.

```bash
cp .env.example .env
# paste the API key into .env
./workshop demo
```

If your key went into `.env.example`, put it in `.env` and run the check again.

**What you can rule out.** Third-party credentials are not the cause, because the workshop uses none. Every tool reads static JSON mock data stored in the repository and calls no external API. The only network dependency is the Claude API itself, and the only key needed is `ANTHROPIC_API_KEY`. This design keeps a room from stalling while attendees set up logins for outside systems. The mocks are scaffolding for teaching: a production agent would use real integrations in their place and keep the same `@tool` contract.